Two specialist agents already exist in Yusuf's project, and he needs a lead agent on a mid-tier model that hands them research, combines their reports and can ask a stronger model for guidance. In Claude Managed Agents, this is a coordinator with specialists and an advisor, a more capable model consulted mid-turn. One call in the Python SDK (`anthropic>=0.121.0`) creates it:

```python
import anthropic

client = anthropic.Anthropic()
WORKER_MODEL = "claude-sonnet-5-5"
ADVISOR_MODEL = "claude-opus-5-5"

client.beta.agents.create(
    name="research_coordinator",
    model={"id": WORKER_MODEL},
    system="Delegate research to your specialists, then synthesize their reports.",
    tools=[{"type": "agent_toolset_20260401"}],
    multiagent={
        "type": "coordinator",
        "agents": [
            "agent_01Res...",
            {"type": "agent", "id": "agent_01Aud...", "version": 3},
            {"type": "advisor", "model": ADVISOR_MODEL},
        ],
    },
    betas=["managed-agents-2026-04-01"],
)
```

Yusuf replaces the shortened IDs with his specialists' real ones. The server allows at most one advisor entry per roster and returns a 400 if the pairing of the agent's model with the advisor model is ineligible. Only the coordinator's primary thread consults the advisor.